**Once a background task finishes, how will I know what happened and where to look? Some of mine aren't even coding tasks.**

Claude tells you at the end. Whatever the task, a Claude Code background session, whether dispatched from agent view (`claude agents`, research preview) or started with `claude --bg`, ends its job with a report saying what Claude did and where the work is. The location takes one of four forms: a path, a branch, a pull request, or the answer itself.

A code change might therefore point you to a branch or pull request, while a question can end with the answer written in the report. To read it, attach to the session's row in agent view, which opens the full conversation.